**PowerShell delete blocked on the home folder variable**

Renata uses Claude Code on Windows to automate workstation cleanup. A PowerShell step that called `Remove-Item` on `$env:USERPROFILE` was blocked, and she wanted to know whether her script or Claude Code was responsible.

The block comes from Claude Code's delete check for PowerShell. On Windows, Claude Code 2.1.359 (January 5, 2027) changed that check to also block `Remove-Item` on these targets:

- `$HOME`
- `$env:USERPROFILE`
- the variables for system folders

Renata's command named the second item, so the block is expected on 2.1.359. Swapping in `$HOME` wouldn't help, since the check covers that variable too. The change was tracked as anthropics/claude-code#111755 and is specific to Windows.